**Only getting 20 Artifacts per request**

*New to this. List Code Artifacts gives me 20 results per call. Can I ask for 1,000 at once?*

Twenty is the default page size, and 1,000 is above the cap. On the Claude Compliance API's `GET /v1/compliance/apps/code/artifacts`, the optional `limit` query parameter sets the maximum number of results. Its minimum is 1, its maximum is 100, and it defaults to 20 when omitted.

```bash
curl "https://api.anthropic.com/v1/compliance/apps/code/artifacts?limit=100" \
    -H 'anthropic-version: 2026-10-21' \
    -H "Authorization: Bearer $ANTHROPIC_COMPLIANCE_API_KEY"
```

Since `limit` is a ceiling, a page may hold fewer results, or none, while more remain. To reach 1,000 Artifacts, pass each response's `next_page` token as `page` and continue until `next_page` is absent.